The standard price of Claude Sonnet 5 is $2 per million input tokens and $10 per million output tokens, in USD. At launch, Anthropic announced these figures as introductory pricing that would run through August 31, 2026, with an increase to $3 input and $15 output scheduled for September 1, 2026. That increase will not occur, and the $2/$10 pricing is no longer introductory.